Every Monday, Ingrid, who coordinates work for a web platform team, sorts through the new bug reports and requests that came in over the weekend. Every Friday she writes the same kind of weekly status note. Both chores repeat on schedule and take time from other work.

Linear's Claude Marketplace listing names this kind of task under "Reduce routine coordination." Linear is a product development system for engineering, product, and design teams, listed as "Powered by Claude." The listing says teams can automate recurring workflows, and it gives a range running "from reviewing incoming issues to preparing weekly updates." Ingrid's Monday triage sits at one end of that range and her Friday note at the other, so both are examples of the recurring work the listing describes automating.